An in-house lawyer at a software company has two data processing agreements (DPAs) on her desk: one from a large customer and one from a vendor she is onboarding. She wonders whether she needs a separate tool for each kind.

She does not. In the Privacy Counsel Plugin (`privacy-legal`) from Anthropic's claude-for-legal GitHub repository, DPA review is bi-directional, and the single `dpa-review` skill handles customer DPAs as well as vendor DPAs. The direction is auto-detected, or it can be asked about. She runs one command for either file:

```
/privacy-legal:dpa-review customer-dpa.pdf
```

The output gives the detected direction, a term-by-term comparison against her playbook, proposed redlines and a policy consistency check. What comes back is a draft for attorney review, so she still verifies it and makes the decision herself.